**Where each tunnel setup task happens**

Some steps in connecting private MCP servers to an agent happen in a browser, and others happen in your infrastructure. Provisioning the tunnel, adding a CA certificate, getting the token and attaching upstream servers to the agent are Claude Console tasks. Running the software that dials in from your network is done with Helm or Docker Compose, and that software is called the tunnel stack. Together these halves form a deployment of MCP tunnels, currently in research preview on Claude Platform.